**My nightly Claude Code task shows Succeeded, so the job got done, didn't it? I can't find the result anywhere.**

Not necessarily. For a run of a Claude Code cloud scheduled task (formerly a routine, in research preview), **Succeeded** means only that the session ended without Claude Code reporting a failure. It isn't a verdict on the work in your prompt.

Blocked network requests, missing connector tools, and work Claude couldn't complete all appear in the run's transcript, and none of them show on the **History** row. Click the run on the task's detail page to open it as a session, and read the transcript to see whether one of those problems explains the missing result.